A junior developer's test server gets a request for a patient record that does not exist. He is about to return a homemade error message and asks a colleague what the body should look like instead.

The answer is the FHIR R4 OperationOutcome resource. The resource examples reference in the `fhir-developer` skill, shipped with Anthropic's experimental Claude for Healthcare plugin, says OperationOutcome is used for all error responses, so his missing-record case shares one structure with every other error. The resource holds an `issue` array. An entry carries a `severity`, a `code` for the kind of problem, and a `diagnostics` message. For a missing resource, the sample pairs severity `error` with code `not-found`:

```json
{
  "resourceType": "OperationOutcome",
  "issue": [{
    "severity": "error",
    "code": "not-found",
    "diagnostics": "Patient/999 not found"
  }]
}
```